**How do Claude API spans get into my service's existing traces?**

*Our C# service already produces OpenTelemetry traces for its own operations. How do we connect the Claude API's spans to them when we use the Anthropic C# SDK?*

Call the SDK from inside one of your own spans. The result is three nested levels: your span contains the SDK span, and the SDK span contains the API span.

In C#, you open a span by calling `StartActivity` on an `ActivitySource`, then make the SDK call within its `using` block:

```csharp
var source = new ActivitySource("MyService");

using (source.StartActivity("summarize_issues"))
{
    // parameters is your Messages request.
    var message = await client.Messages.Create(parameters);
}
```

Your tracer provider needs both sources added with `AddSource`: `"MyService"` and `com.anthropic.sdk.csharp*`.